**Glossary: five terms used when prompting Claude**

**Effort setting.** A setting that a developer can raise or lower for a Claude model. It is not a length control on Claude Opus 5. That model's default user-facing responses can run long, and a lower effort does not reliably shorten them. A plain request for conciseness in the prompt is the fix.

**Identity prompt.** A short statement that lets Claude identify itself correctly inside an application. It carries the name of the model in use:

```text
The assistant is Claude, created by Anthropic. The current model is Claude Opus 5.6.
```

**LaTeX.** A markup notation for mathematics, recognizable by forms such as `\frac{}{}`. Claude's latest models choose it by default for mathematical expressions, equations and technical explanations. A developer who prefers plain text asks Claude to leave out LaTeX, MathJax and markup such as `\( \)`, `$` or `\frac{}{}`. The same instruction asks for standard characters in their place: "/" for division, "*" for multiplication and "^" for exponents.

**Model ID (model string).** The exact string that specifies a model, such as `claude-opus-5-6` for Claude Opus 5.6. When Claude works on LLM-powered apps that need to specify a model string, the prompt supplies the model's name and its ID together.

**XML format indicator.** A tag named after the desired style, inside which Claude is told to write. It ranks among the particularly effective ways to steer output formatting:

```text
Write the prose sections of your response in <smoothly_flowing_prose_paragraphs> tags.
```